**Matching a question to a need: the Circleback plugin's example prompts**

Meeting notes, transcripts, emails and calendar events are the materials that the Circleback plugin puts within reach of Claude Code. The Claude plugin marketplace lists it as a conversational context integration. After the plugin is connected, a user works with it by asking Claude natural-language questions about meeting data, and the listing supplies four sample prompts. Each fits a different situation.

| Situation | Example prompt from Circleback's listing |
|---|---|
| You want to recover the content of one recent meeting | "What did we discuss in last week's product meeting?" |
| You want every meeting with one group in a period | "Find all meetings with the engineering team this month" |
| You want the follow-ups from a call with a client | "What action items came out of my call with [client name]?" |
| You want email discussions on one project | "Search my emails for discussions about the API integration project" |

The examples echo the uses that the listing claims for the plugin. It says users can search their whole conversational history to pull relevant context from past meetings, go over action items, or recall discussions with particular people or companies.

None of the four prompts names a company or uses the word "calendar," yet both are within the plugin's stated scope. Besides opening meeting transcripts and searching emails, Circleback users can look up calendar events and find information about people and companies they have interacted with, all while staying inside their development workflow.